Deleting a user group has a side effect when that group has an assigned Claude Code managed-settings profile: the profile stops applying by way of that group. The Claude Compliance API captures this outcome in its activity feed, so an administrator tracing why a profile stopped applying through a group can filter for `org_claude_code_managed_settings_assignment_deactivated`.

```http
GET /v1/compliance/activities?activity_types[]=org_claude_code_managed_settings_assignment_deactivated
```